**Worked example: editing a Company Overview for sales readers**

Suppose Claude is drafting a Sales / Business Development tear sheet, the client-meeting briefing defined by the tear-sheet skill in the partner-built S&P Global plugin (anthropics/financial-services). The company profile query has returned a summary from S&P Capital IQ (CIQ). The skill's reference file, `sales-bd.md`, shapes what happens next.

*First decision: paste or rewrite.* The instruction is direct: "Do not paste the CIQ company summary." The stated reason is that the summary reads like an SEC filing and will lose a non-finance audience, in the part of the briefing that the reference ranks as most important.

*Second decision: what to cover.* The replacement runs 3-5 sentences in prose paragraphs and answers five questions. What does the company do? Who are its customers? How does it make money? Where does it operate? What makes it distinctive?

*Third decision: vocabulary.* Investor jargon is swapped for ordinary words until a non-finance person understands every sentence.

| Draft wording | Final wording |
|---|---|
| "monetizes" | "sells" |
| "top-line CAGR" | "yearly revenue" |

*Fourth decision: length.* Readability is prioritized over compression. The default for the whole document is 1-2 pages with no strict convention. This is the skill's most narrative-driven type, meant to read like a briefing memo rather than a data sheet, with financials reduced to scale and trajectory.

The same concern for the reader governs the numbers further down the page. For its single profitability metric, the Financial Snapshot uses gross margin rather than EBITDA or net income. The reference argues that gross margin is intuitive, glossing it as "how much they keep after direct costs", and that it signals business health without requiring finance literacy.